# Reading a Claude Managed Agents event stream

A Claude Managed Agents session reports its activity as a stream of typed events. With the Anthropic Python SDK, an application iterates over the beta method `client.beta.sessions.events.stream(session_id)` and branches on `ev.type`. The Claude Cookbook's Slack data analyst bot (April 8, 2026) does this in `relay_stream`, the function that connects the event stream to Slack. Here `app` is the Bolt for Python app.

```python
summary = ""
posted_progress = False
for ev in client.beta.sessions.events.stream(session_id):
    t = ev.type
    if t == "agent.message":
        for b in ev.content:
            if b.type == "text" and b.text.strip():
                summary = b.text
    elif t == "agent.tool_use" and not posted_progress:
        app.client.chat_postMessage(
            channel=channel, thread_ts=thread_ts, text="Running analysis..."
        )
        posted_progress = True
    elif t == "session.status_idle":
        break
    elif t == "session.status_terminated":
        trace = f"https://platform.claude.com/sessions/{session_id}"
        app.client.chat_postMessage(
            channel=channel,
            thread_ts=thread_ts,
            text=f"Session terminated unexpectedly. Trace: {trace}",
        )
        return
```

Two of the four event types describe the agent's work. An `agent.message` event carries text blocks in its `content`. The bot overwrites `summary` with each non-empty block, so the last one seen becomes the final summary. An `agent.tool_use` event shows that the agent has started running commands. The `posted_progress` flag ensures that "Running analysis..." appears only for the first such event of the turn.

The other two describe the session's state, and the bot treats them differently. `session.status_idle` means the turn is done: `break` leaves the loop, and the rest of the function posts the summary and uploads the files that the agent wrote. `session.status_terminated` ends the function with `return`. In that case the thread gets a notice with a link to the session's trace, and neither a summary nor any file is posted.